A developer named Ingrid is working on a Voiceflow agent for an equipment rental firm. The agent has to fetch data from more than one service, combine the replies and branch on the result. No existing integration does this, and a single API request isn't enough.

That is the condition for `voiceflow-functions`, a skill in the Voiceflow plugin for Claude. The plugin's listing on claude.com states it directly: "Use when logic cannot be handled by an existing integration or one API request."

The skill is for creating or debugging Voiceflow function code, sandbox behavior, fetch parsing, outputs and exit paths. Ingrid can bring Claude the whole job, from parsing the fetched replies to setting up outputs and exit paths, and return to the skill if the function needs debugging. Had an existing integration or one API request handled the logic, the stated condition would not have been met.